Building a timeline view for a grant-writing assistant on the Claude API, a developer finds two timestamps on each record of Anthropic staff access. She has been ignoring both and stamping rows with the moment her job first fetched them.

Access Transparency events on the Compliance API Activity Feed carry both fields as RFC 3339 strings:

```json
{
  "type": "anthropic_access",
  "created_at": "2026-06-08T17:12:09.812446Z",
  "accessed_at": "2026-06-08T17:12:06.478035Z"
}
```

`accessed_at` is when the access occurred, which might be up to 2 business days before the activity becomes visible in the feed. `created_at` is when Anthropic recorded the event. The event usually becomes visible shortly after that time, although it can lag by up to 2 business days. The fetch time can thus trail the real access considerably, so the timeline should place rows by `accessed_at` and show `created_at` as the recording time.